**How many agents can be listed, and where**

Twenty agents fit in the list for dynamic workflows, and another twenty fit in the list for delegation, when you define an agent in Claude Managed Agents (beta). The first list is `workflows.predefined_agents` and the second is `subagents.predefined_agents`; both settings are enabled by default, and `subagents` also covers agents that the agent defines itself. The third setting, `advisor`, has no list, takes a `model`, and is disabled by default. Each can be switched separately inside a `multiagent` block of type `multiagent_20261001`. Amazon Bedrock supports neither that type nor advisor models.